**Q: I assumed the compliance log keeps a full copy of each Claude Desktop deployment configuration, so I could restore an old one from it. Correct?**

No. The `claude_desktop_deployment_configuration_updated` activity in the Compliance API feed (`GET /v1/compliance/activities`) does not include the configuration content. It describes the update: the resulting `provider`, `status` and `version`; which endpoint settings changed and the host names they pointed at before and after (`endpoint_changes`); which settings that run or read something on members' machines changed (`local_execution_settings_changed`); and which non-URL provider, project, account or client settings changed (`identity_settings_changed`). Those last two fields give setting paths only, never the values. You can audit what an administrator touched, but the activity won't give you the configuration to restore.